**Why can my friend on Claude Team use Skills when I can't on Enterprise?**

*We just moved to Claude Enterprise and nobody in my group can get to Skills. My friend's company is on Team and she says it simply worked. What are we missing?*

The two plans start from different places. On Enterprise plans, an organization Owner needs to make sure that both Code execution and Skills are enabled in Organization settings, and individual members can't access Skills until both are on. On Team plans, the feature is enabled by default at the organization level, which explains your friend's experience. Ask one of your organization's Owners to check those two settings. After that, the available Skills (task-specific instruction folders that Claude loads) are listed under Customize > Skills.